# Backslashes and garbage in an address check

An aquarium-maintenance company lets Claude read equipment manuals online, limited to a few hosts. While fuzzing the address check, a developer feeds it backslashes and malformed strings and wonders what the right behavior is.

The example URL check for the browser toolset in Anthropic's Python and TypeScript SDKs (beta) covers both cases, although it is not a production policy. It replaces backslashes with forward slashes before parsing, because a browser reads `\` as `/` in a web URL. It also refuses whatever it cannot parse. In these snippets, the variable holds the URL with `https://` added if it had no scheme:

```python
try:
    parts = urlsplit(with_scheme.replace("\\", "/"))
except ValueError:
    return False
```

```typescript
const parsed = URL.parse(withScheme.replaceAll("\\", "/"));
const host = parsed?.hostname ?? "";
```

TypeScript relies on optional chaining. After a failed parse the host is empty and `parsed?.protocol === "https:"` is false, so the URL doesn't pass.